# Decision Guide: Choosing a Token for a Zoom Meeting SDK App on Linux

This guide follows the Meeting SDK Linux reference in the partner-built Zoom plugin for Claude (anthropics/knowledge-work-plugins repository).

**1. Does the app join meetings outside its own account?** If it does, authorization is mandatory beginning March 2, 2026, according to the reference's 2026 authentication update. Three kinds of token are offered as options for meeting that requirement.

**2. Is the app a bot?** For bots, the recommended choice is the App Privilege Token (OBF).

**3. What else is available?** The second listed option is the ZAK Token, or Zoom Access Key. The third is the On Behalf Token, which the reference describes only as being for specific use cases.

**4. Where do token values appear in code?** The reference shows a `JoinParam4WithoutLogin` structure holding a meeting number, display name, password and other join details. Three of its fields carry names matching the three options:

```cpp
struct JoinParam4WithoutLogin {
    UINT64 meetingNumber;               // Meeting number
    const zchar_t* userName;            // Display name
    const zchar_t* psw;                 // Meeting password
    const zchar_t* vanityID;            // Personal link name
    const zchar_t* customer_key;        // Customer key
    const zchar_t* webinarToken;        // Webinar token
    const zchar_t* userZAK;             // Zoom Access Key
    const zchar_t* app_privilege_token; // App privilege token (for raw data)
    const zchar_t* onBehalfToken;       // On behalf token
    bool isVideoOff;                    // Start with video off
    bool isAudioOff;                    // Start with audio off
};
```

`userZAK` is commented as the Zoom Access Key, `onBehalfToken` as the on behalf token, and `app_privilege_token` as the app privilege token, with the added note "for raw data". The App Privilege Token and the On Behalf Token are separate options in the reference, and each has its own field in the structure.